Suspect parts sitting on a plant's own shelf can wait an hour. Parts already built into a customer's product cannot, since they are the escape and a contractual clock is running on them. On that reasoning, containment in a nonconformance report (NCR) is ordered customer side first in every case: `installed_at_customer`, then `at_customer`, `in_transit`, `wip_at_machine`, and finally `finished_goods`. The argument and the ordering both come from `ncr-writeup`, a skill in Anthropic's Claude for Manufacturing plugin.